"Too many arguments," says the Go compiler. Devraj was trying to fetch one stored secret from a vault, saw two IDs in the URL, and passed both as strings.

In the Anthropic Go SDK, each method of the beta service `client.Beta.Vaults.Credentials` accepts just one positional ID. `New` and `List` take the `vaultID`. `Get`, `Update`, `Delete`, `Archive` and `MCPOAuthValidate` take only the `credentialID` plus a params struct, even though their paths, such as `/v1/vaults/{vault_id}/credentials/{credential_id}`, contain `{vault_id}` as well.

```go
// listParams is an anthropic.BetaVaultCredentialListParams
page, err := client.Beta.Vaults.Credentials.List(ctx, vaultID, listParams)

// getParams is an anthropic.BetaVaultCredentialGetParams
cred, err := client.Beta.Vaults.Credentials.Get(ctx, credentialID, getParams)
```

Devraj drops the extra string from his `Get` call, leaving three arguments: the context, the credential's ID and the params struct.